**Sending a client tool's output back to the model**

After your code runs `get_stock_price` and gets "259.75 USD", the Claude API needs to know which tool call that value answers. The model's call arrived as this content block:

```json
{
  "type": "tool_use",
  "id": "toolu_01D7FLrfh4GYq7yT1ULFeyMV",
  "name": "get_stock_price",
  "input": {"ticker": "^GSPC"}
}
```

Place the output in a later message with the `user` role, and link it to the call by copying the block's `id`. The block type for the reply is `tool_result`, and the linking field is `tool_use_id`:

```json
{
  "type": "tool_result",
  "tool_use_id": "toolu_01D7FLrfh4GYq7yT1ULFeyMV",
  "content": "259.75 USD"
}
```